**I updated my subagent's system prompt, but the parent agent still delegates to the old one. Shouldn't it pick up the change automatically?**

It doesn't. In Claude Managed Agents (beta), a parent names the agents it can hand work to in a `predefined_agents` list, under `subagents` or `workflows` in its `multiagent` block. Each entry points at one particular version. Updating the listed agent produces a new version of that agent only, and no agent that lists it is modified, so the parent goes on referencing the version it had.

To route delegation to the new version, update the parent as well, sending a `predefined_agents` list that references that version. If several agents list the same subagent, each of them needs its own update.